# How to Build a Trigger Test Set for an Agent Skill

An Agent Skills skill is said to trigger when an agent loads its `SKILL.md` for a task. Checking that this happens on the right tasks takes a set of eval queries, meaning realistic user prompts that each carry a label saying whether the skill should trigger.

**Step 1: Set the size.** Plan on about 20 queries, with 8-10 that should trigger the skill and 8-10 that should not.

**Step 2: Create the file.** A JSON file such as `eval_queries.json` can hold an array of objects. Each object has a `query` string and a `should_trigger` boolean. For a CSV analysis skill, two entries could look like this:

```json
[
  { "query": "analyze my sales CSV and make a chart", "should_trigger": true },
  { "query": "whats the quickest way to convert this json file to yaml", "should_trigger": false }
]
```

**Step 3: Vary the positive cases.** Should-trigger queries check whether the skill's `description` captures its scope, so spread them along four axes:

- **Phrasing.** Write some formally, some casually, and some with typos or abbreviations.
- **Explicitness.** Name the domain in some ("analyze this CSV") and describe only the need in others ("my boss wants a chart from this data file").
- **Detail.** Mix terse prompts with long ones that include file paths, column names and backstory.
- **Complexity.** Change how many steps and decision points each request involves.

**Step 4: Bury the task in a few queries.** Put multi-step workflows next to single-step tasks. A longer chain of work shows whether the agent can still recognize the skill as relevant when the part it handles is only one link among several.